**A delayed MCP task result in the cloud**

When the result of a Model Context Protocol (MCP) task arrives late in a Claude Code cloud session or a claude.ai chat, one possible cause is a requested polling gap over 30000 milliseconds. Status checks there can honor such a gap unchanged, so servers should stay at 30000 or below. At the other end, a request under 1000 can be lifted to 1000. On a new task, the range that checks follow is 1000 to 30000, and sending no value means 10 seconds or less between checks. The field in question is `pollIntervalMs`.